`ip_allowlist_console_enforced` is an optional boolean on `org_ip_restriction_updated`, an activity in the Compliance API feed at `GET /v1/compliance/activities`. It describes the state after the change. True means the organization's IP allowlist also applies to its IP allowlist settings page. False means people who can change the allowlist may open that page from any address. The field is absent when the change was not to this setting, and for activities recorded before it was added.